**Approve with changes in the Claude Agent SDK**

Approve with changes is a response that the `canUseTool` callback (`can_use_tool` in Python) can give to one of Claude's tool approval requests. The callback modifies the tool's input before the tool executes and returns the modified version in its allow result, using `updatedInput` in TypeScript or `updated_input` in Python. It fits a user who approves the action but wants the request altered first. Typical uses are sanitizing parameters or paths, adding constraints, and scoping access.